A new hire on a privacy team reads a review memo that mentions both the company's preferred breach-notice period and the legal minimum. He asks where each number comes from and which one the team can change.

In the dpa-review skill of the privacy-legal plugin, from Anthropic's claude-for-legal repository, they have separate origins. The specific numeric and substantive positions for a Data Processing Agreement, such as notice periods, breach timelines and acceptable/unacceptable floors, come from the team's playbook, under the `## DPA playbook` heading of this file:

```
~/.claude/plugins/config/claude-for-legal/privacy-legal/CLAUDE.md
```

The regulatory floors that any agreement has to clear come from primary law. The skill tells Claude to research the currently operative rule for each applicable regime and to cite primary sources before stating a floor.